When a summer music festival ends, the developer of its line-up app switches off the job that had Claude return set times as schema-shaped JSON. Out of curiosity, he asks what from those calls stays behind on Anthropic's side, and for how long.

The job used structured outputs, the Claude Platform feature in which a JSON schema travels with the request and the response follows it. Its Zero Data Retention (ZDR) eligibility is "qualified". The prompts he sent are not stored, and neither are Claude's outputs. One item is kept for a while: the JSON schema itself is cached for up to 24 hours, counted from the last time it was used, which here means the app's final request. The rating carries a further condition: restrictions apply to Covered Models.